**I signed in to the `ant` CLI with `--profile` as an admin to add an OpenTelemetry destination. Now my other scripts seem to be running under that profile. I thought the flag only affected that one command?**

The effect lasts beyond the sign-in. Signing in with `--profile` turns that profile into the active profile. From then on, Anthropic SDK clients and `ant` commands that name no profile pick it up. The exception is when `ANTHROPIC_API_KEY` is set, in which case they don't use the active profile.

To undo the switch, run `ant profile activate` with the profile that you had active earlier. If you don't remember which one that was, look at the sign-in output, which prints its name.